One night, an insurer's plugin monitoring job raises an alert for every scanned Claude plugin at once and queues all of them for another download. Each one reads `scan_unavailable`.

In the Plugins API for Claude Enterprise, that pattern calls for restraint. If every scanned plugin in a response reads `scan_unavailable`, scan results might simply be unavailable. The job should skip its tests on `content_scan`, the field holding the scan result, for those plugins in this run. It should also avoid counting the reading as a change, because a changed `content_scan` is what sends an already reviewed version back for review.

Two cases do warrant a flag. One is a plugin that reads `scan_unavailable` while others in the response do not. The other is a plugin that keeps reading that way over several consecutive runs.